**When the processor can't execute the Claude Code binary**

A CPU that meets instructions it doesn't support can stop Claude Code, whether during the installer's run or when launching `claude`. That happens if the binary was built for another architecture, or if the processor lacks an instruction set that the binary needs. Reinstalling by some other method is wasted effort in both cases, since every alternative fetches the identical native binary. The useful move is to work out which of the two causes applies. The message that signals this situation is `Illegal instruction`.